# Pre-Merge Checklist for a Constrained PHP Output Class

Run through these checks before merging a structured outputs model written with the Anthropic PHP SDK. Structured outputs is a stable Claude API feature that constrains the response to a JSON schema, on supported models such as Claude Sonnet 5.6 (`claude-sonnet-5-6`). The sample is a marketplace listing.

```php
use Anthropic\Lib\Attributes\Constrained;
use Anthropic\Lib\Concerns\StructuredOutputModelTrait;
use Anthropic\Lib\Contracts\StructuredOutputModel;

class Listing implements StructuredOutputModel
{
    use StructuredOutputModelTrait;

    #[Constrained(minLength: 5, maxLength: 80)]
    public string $headline;

    #[Constrained(minimum: 6, multipleOf: 6)]
    public int $unitsPerCase;

    #[Constrained(format: 'email')]
    public string $email;
}
```

- [ ] **Three imports are present.** `Constrained` is the attribute, `StructuredOutputModelTrait` is the trait that the class uses, and `StructuredOutputModel` is the interface that it implements. They live under `Attributes`, `Concerns` and `Contracts` within `Anthropic\Lib`.
- [ ] **Nobody assumes the API limits the headline's length.** `minLength` and `maxLength` are taken out of the sent schema. They reach Claude only as text appended to the field's description, and the SDK checks the response against them.
- [ ] **Numeric rules are treated the same way.** The API does not enforce `minimum`, `maximum` or `multipleOf`. For `$unitsPerCase`, the SDK strips both arguments, adds them to the description and validates the returned number against them.
- [ ] **Email fields use `format`.** This argument stays in the schema that is sent, so the API enforces it. `const` is sent and enforced in the same way.
- [ ] **Required fields are intended.** Every non-nullable property becomes required. A property that should be optional needs a nullable type such as `?string`.